Filling in an internal inventory of vendors, a developer at a survey-analytics company reaches the column "longest time data could be kept" for the Claude API. The organization has zero data retention (ZDR), so the developer is about to enter zero.

That entry would be wrong. Neither ZDR nor a HIPAA arrangement with Anthropic rules out retention in every case. Anthropic may still keep data in two circumstances: where the law requires it, and where its automated trust and safety systems have flagged the data. For a flagged chat or session, inputs and outputs may be retained for up to 2 years.

An accurate inventory row records the ZDR arrangement, then lists both exceptions and gives 2 years as the limit for flagged inputs and outputs.